**Q: Two `PreToolUse` hooks, one says allow and one says deny. Last one registered wins?**

No, the decision with the higher priority wins, and here that's `deny`. When several `PreToolUse` hooks in the Claude Agent SDK return different `permissionDecision` values, the ranking is:

1. `deny`
2. `defer`
3. `ask`
4. `allow`

Each decision takes priority over those below it. A hook that returns `allow` loses to any other decision: `ask` beats it, and so do `defer` and `deny`. Between `defer` and `ask`, `defer` applies. A `deny` from one hook outranks whatever the other hooks return. A callback with no opinion can return `{}`, which makes no decision.